**Q: My test server already has Medication resources. I think an R4 MedicationRequest can point at one of them instead of repeating the drug code. Correct?**

Correct. The resource examples reference in the `fhir-developer` skill of Anthropic's Claude for Healthcare plugin lists four required fields for MedicationRequest: `status`, `intent`, `medication[x]` and `subject`. It shows two ways to supply `medication[x]`. You can code the drug inline as `medicationCodeableConcept`, or you can use `medicationReference` to point to a Medication resource. The second form looks like this:

```json
{
  "resourceType": "MedicationRequest",
  "status": "active",
  "intent": "order",
  "medicationReference": {"reference": "Medication/123"},
  "subject": {"reference": "Patient/456"}
}
```